**Can I skip creating a Console Admin API key and list Claude workspaces with my personal key?**

Possibly, under two conditions. First, the personal key has to be scoped to the organization; a key scoped to one workspace is not accepted by the Admin API workspace endpoints. Second, the key acts with your own permissions and nothing more. Organization scope gets the key accepted as a credential, but it doesn't add rights that your user lacks. Only organization admins can create workspaces, for instance, so a developer's personal key doesn't gain that ability. Service account keys follow the same rule: scoped to the organization they can call these endpoints, with the permissions of their service account.